Reviewing, tweaking and shipping Claude's work without bouncing to a separate editor requires a place to run tests or builds and a place to make small changes to files. For the first need, a terminal sits alongside the session. For the second, an editor inside the app opens files, takes spot edits and saves them. These are the integrated terminal and in-app file editor of the redesigned Claude Code desktop app, released by Anthropic on April 14, 2026.